**SPIFFE IDs are URIs. How does Claude API federation match on them, and do wildcards work?**

A federation rule in Workload Identity Federation checks two claims of the JWT-SVID, the signed SPIFFE identity token. `match.subject_prefix` is compared with `sub`, which holds the SPIFFE ID. `match.audience` is compared with `aud`, and must be the audience the workload requests.

```json
"match": {
  "subject_prefix": "spiffe://prod.example.com/ns/inference/sa/worker",
  "audience": "https://api.anthropic.com"
}
```

`subject_prefix` treats the URI as opaque text. An exact SPIFFE ID works, and so does a prefix ending in a trailing `*`. Anything more complex calls for a `condition` written in Common Expression Language (CEL).